**Q: How does a commerce-agents merchant backend tell the agent about gaps, like where a price floor comes from, a short order history, or having no alerts system?**

A: Anthropic's commerce-agents backends guide gives each case a place. In the pricing context, `min_price_basis` says whether the floor is the item's cost or a store rule. Store-wide gaps go in the merchant context's `limitations` list, where each entry has a source and one clause. The retail merchant example returns two: a 90-day order history and an email channel that reports no revenue.

When your platform has no inventory-alert or order-issue object, the backend derives alerts and issues from stock and orders, and it returns only the kinds it can actually compute.